A sales director last studied her main competitor some time ago and suspects she has missed changes, while also wanting a sense of its next moves. Two parts of the `/competitive-analysis` command in the research-agent demo (anthropics/claude-agent-sdk-demos) fit her needs, one looking back and one looking ahead.

Recent Developments, the fourth part of the framework, covers product launches in the last 12 months, partnerships and acquisitions, leadership changes, and funding rounds. The 12-month window is attached to product launches.

Strategic Direction, the fifth part, covers the publicly stated roadmap, analyst predictions, and growth trajectory. The roadmap item is limited to what the company has stated publicly, and outside forecasts enter through analyst predictions.